Reading is allowed four times as often as creating: an organization may send 1,200 read requests in a minute, against 300 create requests. These two separate figures are the rate limits on Claude Managed Agents (beta) endpoints. Both are measured at the level of the organization. Starting a new session falls under the smaller number, while listing or retrieving falls under the larger one. Neither figure replaces the organization's spend limits or usage-tier rate limits.